Approval through a vendor's link gives a company's Claude requests through that vendor up to two benefits. One is a data retention exemption, which has its own vendor conditions. The other is Enterprise Frontier Safeguards (EFS, in beta), which the requests receive only if the vendor supports EFS. In both cases Anthropic's approval through the vendor extends only to the company's internal use, and the application in the Verification Portal, Anthropic's site for applying to programs, has the company confirm this.